**After a session idles out on one of my self-hosted workers, must the next message be handled by that same machine?**

No. For a `self_hosted` environment in Claude Managed Agents (beta), reaching the idle limit means that the worker finishes with the session, while the session itself stays open. Once you send it a new event, a user message for example, it gets claimed again, by either the earlier worker or a different one.

Whichever worker claims it downloads the session's memory stores again. The first worker removed its local copies under `/mnt/memory/<store>/` when it finished with the session, and the memories remained in the store. The idle limit is how long a worker waits on an idle session, and it is 60 seconds unless you change it.